**Child thread stream: the home of a subagent's previews**

A child thread stream, `GET /v1/sessions/{session_id}/threads/{thread_id}/stream`, delivers the events of one subagent's thread in a multiagent Claude Managed Agents session (beta). When the connection is opened with `event_deltas[]=agent.message`, it also carries previews, which are text fragments sent while the model is still generating the reply. No other connection receives them. Each connection previews only the thread it reads, so the session-level stream previews the primary thread and a child's previews are never cross-posted to it.